A parking-garage assistant checks free spaces on two levels at once, and its developer is unsure how Claude will know which count answers which question. In a hand-written tool loop on the Claude Messages API, every `tool_use` block (Claude's request to run a function) has a `name`, an `input`, and an `id`. Run the named tool with that input, then copy the `id` into the `tool_use_id` field of the `tool_result` block that carries the output. In Python, with `execute_tool` as the app's own function:

```python
results = []
for block in response.content:
    if block.type == "tool_use":
        output = execute_tool(block.name, block.input)
        results.append(
            {"type": "tool_result", "tool_use_id": block.id, "content": output}
        )
```

One exception applies: if the request enables Resumable Messages (beta), the tool calls can sit in earlier responses of the turn.